Most of Greta's front-end team chats with Claude inside VS Code and seldom opens a terminal. After she configured the company's credential-injecting startup script for Claude Code, the people who use the editor panel still had no injected credentials.

The chat panel of the Claude Code VS Code extension starts outside the corporate launcher named by `CLAUDE_CODE_PROCESS_WRAPPER`, so it needs a setting of its own. Greta sets `claudeProcessWrapper` in VS Code's user or remote settings to the launcher's path, such as `/opt/corp/launcher`. If the launcher takes arguments, she points the setting at a script that adds them.

She should test before rolling it out, because `claudeProcessWrapper` also changes other behavior, such as the starting permission mode. It is a VS Code setting, distinct from the `processWrapper` key in Claude Code's own settings files.